# Questions and Answers: What Did the Winners Delegate to Claude?

Winners of Anthropic's Built with Opus 4.7 Claude Code hackathon, profiled in June 2026, described how they split the work with Claude.

**How much code did Claude Code write for ARIA?**
About 80% of the raw lines of the factory maintenance system, according to builders Idriss Benguezzou and Adam Hnaien. The figure is their estimate.

**What did the ARIA team keep for themselves?**
They made domain logic and design decisions by hand. Benguezzou handled threshold evaluation, the KB (knowledge base) schema and anomaly detection because "you can't prompt your way to knowing what a maintenance technician actually looks at." Hnaien handled UX, visual language and the constellation concept because "you can't prompt your way to taste."

**How did a full stack developer divide the job?**
Rene Hangstrup Møller, who made the browser puppet show Virtual Puppet Theater, used Claude for concept discussion, planning and code writing. Direction, architecture, review and decision-making stayed with him. Inside the app, Opus 4.7's spatial reasoning handles the visual output, refined by a screenshot-based feedback loop. The code is MIT-licensed on GitHub.

**What role did someone with no programming experience take?**
Benjamin Torralbo compared himself to a site foreman overseeing Claude's technical execution on MaestrIA, his home repair diagnostics app. "Before writing any feature, I asked Claude Code to design the specs, the staged action plan, and the security model: input sanitization against prompt injection, rate limiting, origin validation, and Zod schemas as the single source of truth," he said. "Then I reviewed each feature diff by diff."